**How to Retrieve a Zoom AI Companion Meeting Summary**

These steps follow the "AI Companion Integration" guide in the Zoom plugin of Anthropic's knowledge-work-plugins repository.

1. **Check the three prerequisites.** The Meeting Summary feature must be enabled in account settings, the caller needs a Server-to-Server OAuth app with admin scopes, and the meeting must have ended with a summary generated.
2. **Confirm permissions.** The guide warns that an admin role is required and that standard users may not have access. It says that making the app admin-managed resolves permission issues.
3. **Encode the meeting UUID.** The UUID is the meeting identifier placed in the URL path. One that starts with `/` must be encoded twice, and the example code encodes any other UUID once.
4. **Call the endpoint.** Send `GET /v2/meetings/{meetingUUID}/meeting_summary` to `https://api.zoom.us` with a bearer token.

```javascript
async function getMeetingSummary(meetingUUID) {
  const encodedUUID = meetingUUID.startsWith('/')
    ? encodeURIComponent(encodeURIComponent(meetingUUID))
    : encodeURIComponent(meetingUUID);

  const response = await fetch(
    `https://api.zoom.us/v2/meetings/${encodedUUID}/meeting_summary`,
    {
      headers: { 'Authorization': `Bearer ${accessToken}` }
    }
  );

  return response.json();
}
```

5. **Read the result.** In the guide's example response, the top level holds `meeting_uuid`, `meeting_id` and `meeting_topic`, along with `meeting_start_time`, `meeting_end_time`, `summary_start_time` and `summary_end_time`. The generated content sits in `summary_content`:

```javascript
"summary_content": {
  "summary": "The team discussed Q1 roadmap priorities...",
  "next_steps": [
    "John to finalize design specs by Friday",
    "Sarah to schedule customer interviews"
  ],
  "keywords": ["roadmap", "Q1", "design", "customers"]
}
```

Here `summary` is a text string, while `next_steps` and `keywords` are lists.